For a quick terminal check, a developer at a bike-share operator wants three things per line: which claude.ai project, which cost label, how much. Some lines will have no label, and the script shouldn't stop on them.

The data is a Usage and Cost Analytics API cost report grouped by project and project tag (beta, header `analytics-usage-cost-2026-08-24`, Claude Enterprise only). This Python SDK code prints it:

```python
client = anthropic.Anthropic()

rows = client.beta.organization.analytics.cost.list(
    starting_at="2026-11-01T00:00:00Z",
    ending_at="2026-12-01T00:00:00Z",
    group_by=["claude_project_id", "tags.claude_project[cost_code]"],
    limit=1000,
)

for row in rows:
    tags = row.group.tags or {}
    cost_code = tags.get("claude_project", {}).get("cost_code")
    print(f"{row.group.claude_project_id}, {cost_code}: {row.cost.amount}")
```

`row.group.tags or {}` falls back to an empty dictionary, and the two `.get` calls reach the value under `claude_project` without raising an error when a key is absent. The project ID is `row.group.claude_project_id`. `row.cost.amount` is a decimal string in cents.